**Choosing between a new memory store and an in-place update when dreaming (PHP)**

Whether a dream produces a new memory store or updates its input store in place became a choice for Anthropic PHP SDK users on 2026-08-13. The SDK had supported the dreaming feature since 2026-07-16, when version 0.37.0 shipped. The choice between the two outcomes is made when the dream is created, through `output_behavior`, which was introduced in version 0.42.0.